**Is `ttft_ms` really time to first token?**

*Q: I've been reporting `ttft_ms` from Claude Code spans as the moment the first token arrives. A colleague says that's off. Who's right?*

Your colleague. On the `claude_code.llm_request` span (tracing beta), `ttft_ms` runs from request start until the first event of the API's response stream arrives, and that event comes before the first token. To measure when content begins, use `first_content_ms`, the time from request start to the first content block of the successful attempt. It requires Claude Code v2.1.268 or later and is absent on requests that fell back to the non-streaming path. For total latency, `duration_ms` gives the wall-clock duration with retries included. All three values are in milliseconds.